Logging which Claude Managed Agents session was just opened, and what state it is in, takes two attributes: `session.id` and `session.status`. They are available as soon as the session object comes back. Python code gets that object by supplying a versioned reference to an existing agent, an environment ID and the `async_tools` setting to `client.beta.sessions.create`.

```python
agent_ref = {"type": "agent", "id": agent.id, "version": agent.version}

session = client.beta.sessions.create(
    agent=agent_ref,
    environment_id=environment.id,
    async_tools={"type": "enabled"},
)
print(f"Session {session.id}: {session.status}")
```